**Q: I saw a plugin called Diffchecker in the Claude plugin marketplace. It only compares plain text files, right? I mostly need to mark up changes between two Word contracts.**

It handles more than plain text. The Diffchecker plugin compares text, images and spreadsheets, and it also redlines Word and PDF documents, so marking up the changes between two Word contracts is within what its listing describes. The work happens on your own computer through Diffchecker Desktop. The plugin is made by Diffchecker, and its listing in the Claude plugin marketplace is marked "Anthropic verified."